`find-free-times` belongs to the Appointment Booking for GoHighLevel plugin in the Claude marketplace. The skill finds free appointment times in a GoHighLevel calendar and turns them into an offer for a customer. According to its description, it is for moments when someone asks "when am I free," or asks for open slots, availability or the next opening.